Customer service involves two groups with different needs: agents working on complex issues need support in real time, and end-customers want to help themselves right away, whether by voice or through a digital channel. Amazon Connect built one AI-driven assistant to serve both groups. According to Anthropic's case study, that assistant runs on Claude and is called Amazon Q in Connect.